**Q: Two things puzzle me in "Ship Your First Managed Agent". When does memory get hooked up to a session, and how do I get at files the agent produced?**

The workshop's notes for Claude Code (its CLAUDE.md in anthropics/cwc-workshops) cover both. Claude Managed Agents memory stores attach when a session is created, not afterwards. In the workshop code, the memory resources are added in `start_session()`, and a session that began without a store cannot have one attached later.

For output, look at what the agent writes under `/mnt/session/outputs/`. Those files can be listed with the session's ID as the scope:

```python
files.list(scope_id=session_id)
```

Allow for a short delay. The notes say the files appear in that listing a few seconds after the turn ends, so a call made the instant a turn finishes may not show them yet.